What can an application do once Claude Fable 5.2 has refused a request? It can try a different model. One route is retry logic in your own code, and a second is the SDK middleware. The third lets the retry happen on the server: this is server-side fallback, a beta feature on two platforms, the Claude API and Claude Models on Google Cloud (Anthropic managed).